**Q: My MCP server exposes skills, and I'd like more than a printout. Can the MCP Inspector CLI check the skills that come back?**

Yes, add `--verify`. The MCP Inspector CLI has two skills methods for Model Context Protocol (MCP) servers, and both accept that flag, which checks the skills the server returns. The methods differ in what they require: `skills/list` needs no companion flags, while `skills/get` requires `--uri`.

```bash
mcp-inspector --cli node build/index.js --method skills/list --verify

mcp-inspector --cli node build/index.js --method skills/get --uri <uri> --verify
```

`--verify` is optional on both methods, and it is one of the CLI's gates for CI use.